To let an agent know a runtime detail such as the user's timezone after a Claude Managed Agents session has started, wrap the detail in a text item, place it in an event's `content`, and set the event type to `system.message`. In Python, the beta SDK call looks like this:

```python
client.beta.sessions.events.send(
    session.id,
    events=[{
        "type": "system.message",
        "content": [{"type": "text", "text": "The user's current timezone is America/New_York."}],
    }],
)
```

The text is appended to the system context without replacing the original prompt. An unsupported primary model causes the event to be rejected.